A migration script has finished at a genealogy website: each subscriber is now registered with Anthropic, and the returned IDs sit in a new database column. The code that calls the Claude API to transcribe old letters hasn't been touched, yet the ticket is marked done.

The ticket should be reopened. Those registrations are user profiles, one per end customer (a customer who uses Claude through your product), and creating them is only half of attribution. The profile's ID must also be sent on every request made for that end customer, since the ID is what connects the traffic to the profile.

Two jobs remain. First, the transcription code looks up the subscriber's user profile ID and sends it with each request. Second, the team checks that its end customers' requests do carry a user profile ID.